Output schemas, MCP server definitions, tool definitions and the system prompt have something in common for a company that serves customers through Claude Platform. If a customer holds their own Amazon S3 or Google Cloud Storage bucket under Enterprise Frontier Safeguards, none of those four pieces of the company's setup appear in the records written there as Transcripts. The omission is stated for Claude Platform specifically.